**Q: We got a subpoena for our files in a lawsuit between two other companies. We aren't even in the case. What objections does the claude-for-legal triage skill normally look at?**

That situation is what the subpoena-triage skill in Anthropic's litigation-legal plugin calls a third-party document subpoena (civil): the company is not a party to the litigation, but someone wants its documents. The skill lists four usual objection categories for this type. They are relevance, burden, privilege, and place of compliance or geographic reach. The skill says to confirm the specifics against the forum's rule that it has Claude research first, because subpoena types carry different rules.